**Removing a member from a workspace with the Claude API**

Taking a member out of a workspace is done in the Claude API by sending a DELETE request to that member's path, which carries the workspace's ID followed by the user's ID. The operation's name is Delete Workspace Member, and its method and path are:

```
DELETE /v1/organizations/workspaces/{workspace_id}/members/{user_id}
```

A GET to this same URL is Get Workspace Member and a POST is Update Workspace Member, so the method decides which Workspace Members operation runs.